`maxIdleMs` in TypeScript, `MaxIdle` in Go and `max_idle` in Python name the same `EnvironmentWorker` option for self-hosted Claude Managed Agents (beta). It sets how long the worker waits on an idle session before finishing with it, 60 seconds by default, and idle time with a `requires_action` stop reason is excluded. Five minutes is `300_000` in TypeScript, `anthropic.Ptr(5 * time.Minute)` in Go and `300` in Python. The limit is disabled by `0`, `new(time.Duration)` and `None` respectively.

```python
worker = EnvironmentWorker(
    client,
    environment_id=environment_id,
    environment_key=environment_key,
    max_idle=300,
)
```